An "Always allow" approval given to a connector in the Claude for Outlook add-in can be made inactive on a device without being erased. In that state Claude is not offered the connector's tools, and a call it attempts anyway is refused by the add-in. The approval remains stored, however, so the next person to re-enable the connector gets the earlier choice back in effect. A user reaches this state by selecting the + button at the message box, then "Connectors", and switching the connector off.